**Setting how a Claude Code session handles approvals**

Every Claude Code session has a general stance on approvals that holds before any finer-grained permission rule comes into play. You choose that stance from six values: `plan`, `auto`, `acceptEdits`, `dontAsk`, `bypassPermissions`, or `default`. Whichever one is active defines the session's baseline approval behavior, and Claude Code calls this setting the permission mode.